Estimated tax that a business owner has already paid this year should reduce what is still owed, so the amount has to be known before the math begins. To collect it, the user is asked, "Have you made any estimated tax payments so far this year?", and whatever they report is deducted from the estimated annual liability. That question is the second step of the worked quarterly estimate example in tax-season-organizer, a skill in Anthropic's Small Business plugin, and it comes ahead of the calculation step.